**Field guide: three places to look in a Messages API response that used Agent Skills**

Agent Skills are folders of instructions, scripts and resources that extend Claude. In the Claude Messages API they are listed in the `container` parameter and run through the code execution tool, which the request must include. Three parts of the response tell an application what to do next.

**`stop_reason`.** Some Skill operations are too long for a single request. The value `pause_turn` means that the API paused such an operation before it was done. To let Claude carry on, the application returns the response unchanged in another request, together with the container ID. If the ID is left out, the files made earlier in the turn are lost.

**`container`.** A request that names Skills but gives no container ID gets a newly created container. The response describes it with an `id`, which later requests use to return to the same container, and an `expires_at` timestamp.

**`content`.** Excel, PowerPoint, PDF and Word documents are written while code runs, and the response refers to each one with its own `file_id`. The document itself has to be fetched separately with the Files API. The IDs are nested inside the code-execution tool result blocks:

| Level | Type | What it holds |
| --- | --- | --- |
| Item in `response.content` | `bash_code_execution_tool_result` | a `content` value |
| That `content` value | `bash_code_execution_result` | a `content` list |
| Each entry in the list | `bash_code_execution_output` | one `file_id` |

With the Anthropic Python SDK, the first two parts of a `response` returned by `client.messages.create` are read directly:

```python
print(response.stop_reason)
print(response.container.id, response.container.expires_at)
```